Bike-rental shops each get a maintenance-scheduling agent in a separate pod. In the first prototype, the pod announces `shop=harborside` on startup, and the server replies with that shop's Claude credential.

That handshake breaks two rules for agent sandboxes in Linked billing, the Claude Platform OAuth beta in which each customer's OAuth access token bills only that customer. First, the back end decides which customer a sandbox serves from the sandbox's own identity, such as its pod identity, and never from a value that the sandbox sends. Second, a sandbox is sent only the token of the customer it serves.

In the prototype, faulty agent code could name a different shop and receive its token, and anyone who holds an access token can bill that customer until it expires. The fix is to record which shop each pod serves, look the shop up by pod identity, and deliver that single token.